**Design note: access plan for a team on Claude Models on Google Cloud (Anthropic managed)**

This plan covers three groups in one Google Cloud project and the Google Workspace change that one of them needs.

**Reporting job.** It only lists and reads workspace resources, so it receives `roles/claude.viewer` (Claude Viewer). That role is read-only and consists of every `get` and `list` permission on workspace resources.

**Developers.** They send messages, count tokens, and manage files, batches, skills, and Claude Managed Agents resources. Those actions create or change workspace resources, which calls for `roles/claude.user` (Claude User).

**Platform owners.** They act on the Anthropic organization as a whole through organization-level routes, so they get `roles/claude.admin` (Claude Admin), which adds the permissions checked on the organization to everything Claude User allows. Of the three groups, only they can open the Claude Console.

**Google Workspace change.** Our administrator, who has the **Service Settings** privilege, allows the Claude Console app through **Security > Access and data control > API controls > Manage App Access > Configure new app** in the Google Admin console, searching for client ID `713353885684-ipfv4m15r2hpjl35kb76napu1lghk3mc.apps.googleusercontent.com`. For **Scope**, leaving the top organizational unit selected would cover everyone. We instead use **Select org units** and **Include organizations** to pick the units that the platform owners are in.

For **Access to Google data**, our organization restricts no Google services, so **Limited** fits: it gives the app unrestricted Google services only. We rejected **Trusted**, which opens restricted services too, does not confine the app to the scopes the Claude Console requests, and is meant for cases where both **Limited** and **Specific Google data** are unusable. The administrator completes the change with **Finish**.